# Anatomy of a Row in the Claude Enterprise Per-User Cost Report

Get Per-User Cost, `GET /v1/organizations/analytics/user_cost_report`, is a legacy Claude API endpoint for organizations on a Claude Enterprise plan. It needs an API key with the `read:analytics` scope. New integrations should use `GET /v1/organizations/analytics/cost` in the Usage and Cost Analytics API instead.

**Order and count of rows.** The response carries a `data` array, ranked by the metric in `order_by` and sorted in the `order` direction. A user normally gets one row. Adding `group_by[]` or `bucket_width` can give a user several. Rows that exist because of a `cost_type` or `token_type` split stay next to each other and are ranked as one unit.

**Who.** The `actor` object identifies the person the cost is attributed to. Its `type` is always `"user_actor"`, and it holds `user_id` (a tagged user ID), `email_address`, `name` and `deleted`.

**How much.** Two strings report money, both in fractional cents. `amount` is the cost after discounts and before credits, while `list_amount` is the list price before discounts. An `amount` of `"1250.5"` therefore means $12.505. The `currency` field is currently always `"USD"`.

**For what.** `cost_type` names the cost component: `tokens`, `web_search` or `code_execution`. A null there marks a row that is the combined total.

**When.** With `bucket_width` set to `1d`, `1h` or `1m`, the row's `ending_at` is an RFC 3339 timestamp for the exclusive end of its UTC time bucket, which is `starting_at` plus one `bucket_width`. A daily row starting at `2026-09-01T00:00:00Z` ends at `2026-09-02T00:00:00Z`. Without `bucket_width`, the row's `ending_at` is null.